A freelance developer working from another time zone sends a practice shop a date and time with no indication of its zone, and he expects the shop to assume his local clock. In tinyshop, the made-up shop in Anthropic's claude-cookbooks repository, `RULES.md` rules out that guess. Rule 25 says: "Times are timezone-aware and in UTC everywhere. A time without an offset is bad input." He has to include the offset, the part of a timestamp that gives its difference from UTC. Since rule 28 answers bad input with 400, that is the status he should expect without it.

When he then lists orders page by page to check his work, rule 27 applies: paging through a list shows every order exactly once. A skipped order or a repeated one breaks the rule.